An audiobook producer's agent hands long mastering jobs to async tools on the Claude API, where a slow call is answered right away with `status: "running"` and its result follows later. The hand-written loop sometimes touches up earlier parts of the conversation, and the developer asks which changes are safe with preserved thinking.

Preserved thinking involves a prefix check, which some edits to a conversation can fail. The normal async traffic is safe: running results and late results both pass. Edits that can fail the check include:

- adding the wait tool entry,
- editing the wait tool entry,
- editing a result that comes before a response with a thinking block.

The list gives examples and is not complete. What happens after a failed check depends on the model. The agent should report a finished job as a late result and leave such earlier entries unedited.